A small factory function in a PHP fleet-maintenance app takes a class name and runs `new $class()` to build whichever Claude client is configured. The approach breaks as soon as Google Vertex AI or Microsoft Foundry is selected.

The four clients in the Anthropic PHP SDK are built in two ways. `Vertex\Client` and `Foundry\Client` have private constructors, so `new` is unavailable and the static `fromEnvironment()` method creates them. `Anthropic\Client` and the Amazon Bedrock `MantleClient` are created with `new`. The factory needs one branch per provider:

```php
use Anthropic\Client;
use Anthropic\Bedrock\MantleClient;
use Anthropic\Vertex;
use Anthropic\Foundry;

$client = match ($provider) {
    'anthropic' => new Client(),
    'bedrock' => new MantleClient(awsRegion: 'us-east-1'),
    'vertex' => Vertex\Client::fromEnvironment(
        region: 'global',
        projectId: 'my-project-id',
    ),
    'foundry' => Foundry\Client::fromEnvironment(
        baseUrl: 'https://<resource>.services.ai.azure.com/anthropic/v1',
    ),
};
```

Foundry requires `baseUrl` or `resource`. The Vertex branch needs `google/auth` installed, and reading AWS credentials from the environment needs `aws/aws-sdk-php`.